Flowcharts, wireframes, mind maps, sequence diagrams, docs and boards each get an edit tool of their own in one Claude marketplace plugin. The matching tool names are `edit_flowchart`, `edit_wireframe`, `edit_mindmap`, `edit_sequence_diagram`, `edit_doc` and `edit_board`, so editing is split by content type across six tools. They belong to the Whimsical plugin for Claude, listed on claude.com.